Each line logged by the Claude API's TypeScript quickstart is the `text` of a block that passed the test `block.type === "text"`. Those blocks belong to `message.content`, and `message` is a constant assigned from an awaited request for `"claude-opus-5-6"` with `max_tokens: 1000` and one `role: "user"` entry. The Anthropic TypeScript SDK method being awaited is `client.messages.create`.

```typescript
const client = new Anthropic();

const message = await client.messages.create({
  model: "claude-opus-5-6",
  max_tokens: 1000,
  messages: [
    {
      role: "user",
      content: "Which planets have rings?"
    }
  ]
});

for (const block of message.content) {
  if (block.type === "text") {
    console.log(block.text);
  }
}
```